A freelance developer has just delivered a booking feature that passes every test, but she dreads rereading it. The logic is tangled, the style shifts from one function to the next, and she will be maintaining it for the client for years. She wants it tidied without any change to what it does.

Code Simplifier is built for that job. It is a plugin listed in the Claude plugin marketplace on claude.com, and its listing describes an autonomous agent that refines and simplifies code for improved clarity, consistency and maintainability. The condition she cares about is part of the description: the agent makes its improvements while preserving all original functionality and behavior. By that account, the booking feature should come out easier to read and maintain, and it should still behave the way it did when she delivered it.